# Design note: IAM roles in Claude Managed Agents on Amazon Bedrock

A deployment of Claude Managed Agents (beta) on Amazon Bedrock involves two kinds of IAM role. The signing role is the one whose credentials sign your application's requests. The session role is the one that a session runs as.

**Permissions are planned separately.** The two roles need different permissions. Claude Managed Agents also defines its own IAM actions under the `bedrock:` prefix. AWS's guide to Claude Managed Agents lists what each of the two roles needs.

**The session role comes from the agent by default.** Every new agent must carry `execution_identity`, because Amazon Bedrock requires it. Java and PHP spell the field `executionIdentity`, and C# and Go spell it `ExecutionIdentity`. The role that it names applies to the agent's sessions, except when a session names a different role.

**Subagents share the session role.** In multiagent work, a coordinator's session involves other agents as subagents. Those subagents run as the role of the coordinator's session. The role configured on a subagent's own agent is not the one used there. Suppose that a coordinator's session runs as role A and that a subagent's agent names role B. Within that session the subagent runs as role A, so role A is where the permissions for its work belong.

**MCP tools have a second control.** Agents get their MCP tools from Amazon Bedrock AgentCore Gateway, and AWS's Web Search Tool is one of them. Access depends on the session's IAM role and on the gateway's own authorization, so a design should account for both.